Claude for Android, Claude for Windows, and Claude in Chrome can't yet sign in to websites with credentials you stored. For that you need Claude on the web, Claude for iOS, Claude for Mac running macOS 15 or later, or Claude Duet outside the Android and Windows apps. Two browsers are supported: the cloud browser and the browser built into Claude for Mac. These are the platform limits of saved logins, which is in beta and gradually reaching US users on Pro, Max, and Ultra plans.